**How to assemble a Zoom Phone scope list for an administration tool**

These steps use `granular-scopes.md`, the granular OAuth scopes reference in the oauth skill of the Zoom plugin for Claude (anthropics/knowledge-work-plugins, `partner-built/zoom-plugin`). The tool in this walkthrough manages firmware update rules, loads emergency service locations in bulk and sends faxes.

1. **Learn the shape.** Across Dial by Name Directory, Emergency Addresses, Emergency Service Locations, External Contacts, Fax and Firmware Update Rules, scopes read `phone:<action>:<resource>:<level>`, and each endpoint comes in an `:admin` and a `:master` variant. Append one of those levels to each scope in step 2.

2. **Add the firmware rule scopes.** Use `phone:read:list_firmware_update_rules` to list rules, `phone:read:firmware_update_rule` to get one rule's information, `phone:write:firmware_update_rule` to add a rule, `phone:update:firmware_update_rule` to update it and `phone:delete:firmware_update_rule` to delete it.

3. **Add the firmware listing separately.** "List updatable firmwares" sits in the Firmware Update Rules group but needs `phone:read:list_firmwares:admin` or `phone:read:list_firmwares:master`, which is not one of the rule scopes.

4. **Pick the batch scope for bulk loading.** "Batch add emergency service locations" requires `phone:write:batch_emergency_locations:admin` or `phone:write:batch_emergency_locations:master`. The scope for adding a single location, `phone:write:emergency_location`, is a different one.

5. **Cover faxing with one scope.** "Send fax" and "Upload fax file" list identical scopes, `phone:write:send_fax`, `phone:write:send_fax:admin` or `phone:write:send_fax:master`, so one entry serves both endpoints.